When a tool call in a Claude Managed Agents (beta) stream has the permission "ask", it is waiting for the client's decision. That applies to agent tool calls and to MCP tool calls, where `McpServerName` can be joined to the tool name for the approver. In C# the decision travels as a `BetaManagedAgentsUserToolConfirmationEventParams`. Below, `Approve` is your own function and `permission` is `e.EvaluatedPermission?.Raw()`.

```csharp
Task Confirm(string id, bool allowed) => client.Beta.Sessions.Events.Send(session.ID, new()
{
    Events = [new BetaManagedAgentsUserToolConfirmationEventParams { ToolUseID = id, Result = allowed ? "allow" : "deny" }],
});

// inside switch (e.Value)
case BetaManagedAgentsAgentToolUseEvent call when permission == "ask":
    await Confirm(call.ID, Approve(call.Name, call.Input));
    break;
case BetaManagedAgentsAgentMcpToolUseEvent call when permission == "ask":
    await Confirm(call.ID, Approve($"{call.McpServerName}/{call.Name}", call.Input));
    break;
```